`anthropic`, a key in the egress policy of the Claude Enterprise MCP tunnel Helm chart, is handled differently on new and running stacks when you add a forward proxy. A new install gives it the proxy's port and IP ranges:

```yaml
networkPolicy:
  egress:
    enabled: true
    anthropic: {port: 3128, cidrs: [10.20.0.15/32]}
```

On a running stack, a new value can cut the old pods' connections. Leave it unchanged until a second egress policy change, and allow the proxy under `mcpServers` with its `cidr` and `port`.